When an MCP server returns a supported time-series format, a Prometheus range query result for example, Claude Code can chart it automatically. Switching off **Auto charts** in `/config` ends just those automatic charts. The built-in mod responsible also gives Claude a chart-drawing tool, and disabling it in `/plugin` turns the whole mod off. Its name is `cc-plugin-easel`, and it is on only where requirements such as these are met: macOS or Linux outside WSL, a claude.ai subscription, and v2.1.321 or later, or v2.1.326 or later on Team and Enterprise.